A vending machine operator has a Java service for restocking and a C# service for machine repairs. Both teams copied field names from a colleague's Python prototype, and now they need the right spellings for letting the agent chat while slow inventory checks run.

The feature is async tools in Claude Managed Agents (beta, header `managed-agents-2026-04-01`). Two of its field names change with the SDK language:

| Field | Java, PHP | C#, Go |
| --- | --- | --- |
| `async_tools` | `asyncTools` | `AsyncTools` |
| `evaluated_permission` | `evaluatedPermission` | `EvaluatedPermission` |

The first is the session setting that turns the feature on at creation. The second appears on tool call events, where the value `ask` means the client must review the call and send a `user.tool_confirmation` event. The restocking team therefore writes `asyncTools` and `evaluatedPermission`, while the repair team writes `AsyncTools` and `EvaluatedPermission`.